**Hi! Quick sanity check on EFS data copies. If they sit in our own bucket, we can read them and clear them by changing settings, right?**

Neither assumption holds. Once your organization gets access to Enterprise Frontier Safeguards (EFS, in beta) on Claude Platform on AWS, any workspace configured to retain data may keep copies of your API requests and responses, whether in Anthropic-managed storage or in your bucket. Your team can read a copy in only two cases: you've connected **Safety Case and Transcript storage**, or Anthropic has flagged that copy for your review. As for clearing them, later changes to workspace or organization settings leave copies that were already kept in place.